When payment for a Claude Pro, Max, or Ultra plan runs through an iOS device because the signup happened in the app, the cancellation is done there as well. The route starts at the side menu, continues with the gear or initials at the bottom, and then goes to "Billing." The last option to pick is "Manage subscription," after which Claude for iOS subscribers follow the cancellation prompts.